Crossword clue sheets at a puzzle publisher go back and forth between an editor and an agent until every rule is met. The developer wants that cycle automated and pencils in fifty attempts as a ceiling.

Claude Managed Agents runs this cycle itself once a session receives a `user.define_outcome` event. The harness, the system running the agent, grades every iteration of the work against the rubric the developer supplies, and the agent keeps revising until the work passes. The optional `max_iterations` field sets the limit on iterations. Leaving it out means 3, and the largest permitted value is 20, so fifty is out of range. In the Python SDK, with `CLUE_RUBRIC` holding the editor's rules as a string:

```python
client.beta.sessions.events.send(
    session_id=session.id,
    events=[{
        "type": "user.define_outcome",
        "description": "Write the clue sheet as clues.md",
        "rubric": {"type": "text", "content": CLUE_RUBRIC},
        "max_iterations": 20,
    }],
)
```